**When I loop over the tool runner in the Anthropic Python SDK, is that one API call whose output I'm stepping through? I'd like to understand what each pass does.**

It isn't a single call. The runner returned by `client.beta.messages.tool_runner`, a helper in the SDK's beta namespace that handles tool calls automatically, sends an API request on every iteration of your loop.

After sending the request, the runner looks at the response. If it includes a call to one of the tools you supplied in `tools`, the runner calls that tool. The tool's result goes back to the model in the next iteration. With a weather tool, for instance, one pass can bring back a call to that tool, and the following pass sends the weather result to the model.